Each Monday a calendar reminder tells Adaeze, an engineering lead, to ask Claude to look for outdated dependencies across her team's services. In busy weeks she dismisses the reminder and the check doesn't happen.

Adaeze already sends this request through a Claude project, one ongoing conversation in which Claude coordinates related work by starting a thread per task. Projects are in public beta on Pro, Max, Ultra, Team, and Enterprise plans. Claude can create scheduled tasks from a project, so recurring work like her dependency check is a candidate for one. A task created from a project belongs to Claude Code's scheduled tasks feature, which automates work and covers schedules, triggers, and management. When she wants to understand when the task runs, what triggers it, or how to manage it, scheduled tasks is the feature to look up.